**The skill loads, but typing its name does nothing**

A Claude Code skill can be loaded while the name you gave it is absent from the `/` menu and fails to invoke the skill when typed. This pattern appears when refused characters, for example a no-break space or an icon-font glyph, are confined to the frontmatter of `SKILL.md` and the folder name is clean. Renaming the folder isn't the remedy in that case. Open `SKILL.md`, find the `name:` line, and delete the offending characters from the `name` value.